Last month Amara, an executive assistant, set up her Claude desktop app so that Claude could read courses and tutorials from Anthropic's free learning site. Now she is starting to work in Claude Cowork and is hunting for a separate place to install the same thing again.

A second setup is unnecessary. Claude Cowork uses the same connectors as Claude on the web and desktop. The Claude Academy connector is connected once, under Customize → Connectors, and from then on it is available in Cowork sessions. Because Amara already clicked Connect on Claude Academy there, she can open a Cowork session and ask, for example, "List every Academy tutorial for Claude Cowork." A colleague who has never connected it does the same one-time step under Customize → Connectors.